# Credit Underwriting Across Claude Cowork, Claude for Excel and Claude for Word

Claude Academy's credit memo workflow divides a loan renewal among three surfaces. Analysis comes first, in a conversation with Claude in Claude Cowork, where the ratios are computed and checked against lending policy. Cell edits to the spread, the Excel workbook that models the borrower's financials, happen in Claude for Excel with that workbook open. The credit memo for committee is drafted last, in Claude for Word. Throughout, Claude pulls the spreads and runs the ratios, and the credit decision belongs to the user.

Outside data reaches the first conversation through the S&P Global connector. A connector links Claude to an external service, and this one supplies the borrower's filings, several years of financials and peer spreads. It has to be enabled before use, and Claude lists it as "S&P - Deterministic Retrieval".

With connector data and the underwriting workbook side by side, Claude can report three things:

- **Policy breaches.** It tests ratios such as debt service coverage (DSCR), funded debt/EBITDA, fixed charge coverage and the current ratio against their thresholds.
- **Movement.** It shows which ratios changed since the last review, for instance DSCR falling from 1.68x to 1.42x while still passing a 1.25x minimum.
- **Mismatched assumptions.** It identifies model inputs that disagree with the statements or with the borrower's own guidance.

The step from spreadsheet to document needs little effort, because the Claude for Excel conversation carries into Claude for Word. When the memo template opens, Claude already knows which ratios moved and which exceptions the user chose to surface, so "draft the credit summary and the exceptions section" is a sufficient request.